**A single string value where a parameter was malformed**

Under default settings, a malformed tool parameter does not vanish: the Claude API's buffering hands it to the client as one string value. That is the same underlying failure that shows up as truncated or invalid JSON when fragments stream unbuffered. The difference lies in which side bears the failure. The setting that shifts it from server to client, without creating it, is `eager_input_streaming: true` on the tool definition.